Between grant deadlines, a development officer named Lucia has been asked to find out how her youth mentoring nonprofit could bring in one of Anthropic's AI-trained fellows. She wants a single overview that she can watch when her schedule allows.

Anthropic has an on-demand webinar for this, titled "Claude Corps: How to Become a Host Organization." Claude Corps is the program that places early-career fellows inside nonprofits for a fully funded 12-month fellowship, and a host organization is the nonprofit where a fellow works. The webinar walks through what hosting a fellow looks like. It covers what Anthropic and CodePath, its partner in the program, will provide to hosts, what is asked of hosts, and how to apply. It also includes an open Q&A on hosting, projects and applications. Lucia can find it at https://claude.com/resources/webinars/claude-corps-how-to-become-a-host-organization.